Secrets or credentials can flow back to a self-hosted Claude Code session when a call is made as the AWS or Google Cloud identity of the proxy's machine or pod. The self-hosted Agent Proxy, in public beta, is able to sign requests and obtain tokens under that identity, a credential source known as the proxy's own cloud identity. Because of the risk, the identity's entry in the proxy's YAML secrets file should leave out secret stores and other risky hosts.